A build tool that hands a refactoring job to an agent usually wants to show live progress, let its user change course partway through, and reply if the agent stops to wait for input. Claude Managed Agents (beta) covers all three with event-based communication. Live progress comes from an open session event stream. Changing course, whether by interrupting or redirecting the run, is done by sending events. Replying is what the tool does whenever the session pauses for input.